**Bolta for Social Media checks: an overview**

"Bolta for Social Media checks" is a plugin in the Claude plugin marketplace on claude.com. Its listing sums it up as "Bolta's checks in words" and then explains the phrase: "Claude shows what will happen and waits for your yes before anything public, approved, turned down or final in Bolta."

That description sets out a sequence with two parts. First, Claude lays out what an action in Bolta is going to do. Second, Claude holds the action until the user agrees to it. The pause applies to four kinds of action: those that are public, those that approve something, those that turn something down, and those that are final.

The plugin includes a skill called bolta-checks. The skill carries the instruction that matches the plugin's description: "Ask the user before any Bolta action that is public, approved, turned down or final." The same four categories therefore appear twice on the listing, once as a description addressed to the person installing the plugin and once as a direction addressed to Claude.

On installation, the listing gives one short instruction, "Install next to bolta." A user who adds "Bolta for Social Media checks" is thus told to have it in place alongside bolta, since the checks it describes concern actions taken in Bolta.